Gwen's organization brokers logins through Keycloak, and the tokens that reach her Claude apps gateway name a broker client, not the gateway's own client, as the party they were issued to. She wonders whether she has to re-register the gateway under the broker's ID.

The value she is looking at is `azp`, the authorized-party claim in the token. The gateway accepts its own `client_id` there. To accept further values, she lists them in the optional `additional_authorized_parties` field of the `oidc` block in `gateway.yaml`, which exists for Keycloak broker and token-exchange flows:

```yaml
oidc:
  client_id: claude-gateway
  additional_authorized_parties: [keycloak-broker]
```

The listed values are accepted in addition to `client_id`, so the gateway's existing registration stays as it is.